**`tunnel.tokenVersion` and `setup.force=true`**

`tunnel.tokenVersion` is the Helm value to increment when rotating the tunnel token of a Claude Platform MCP tunnel (research preview) deployed with programmatic access, the mode where the chart's setup component provisions credentials. After incrementing it in `values.yaml`, upgrade with `--set setup.force=true`, because the setup component re-runs on upgrades only when forced. No API token needs revoking, as the component authenticates with Workload Identity Federation.

```bash
helm upgrade mcp-tunnel \
  oci://us-docker.pkg.dev/anthropic-public-registry/charts/mcp-tunnel \
  --version 2.1.0 \
  -n mcp-tunnel \
  -f values.yaml \
  --set setup.force=true
```